"A number alone is not an answer," according to the artifact style guide of Anthropic's Small Business plugin, so a headline figure on one of its pages comes with a plain-English sentence and not just a label. In the guide's example, a cash-on-hand amount is followed by "About 11 weeks of runway at current burn." That sentence is the `.stat-context` line, sitting under the `.stat-label` and the large `.stat-figure`, which is styled with `--font-mono`, `--text-3xl` and `tabular-nums`. The three parts make up the stat tile, class `.stat-tile`.